The team behind a language-tutoring app built on the Claude API wants faster replies and is eager to start comparing models this afternoon. They have an eval, a task set that scores tutoring quality, but nothing is written down about what is being tested or what would count as a win.

A measured latency search has two stages before any comparison. The first is agreeing the plan: which levers (changes that can shorten the wait) are in, which are out and why, the budget for measuring, and the cost limit per task.

In the second stage the team runs the baseline, which is the current setup. They write down five decision rules and price the plan, holding back the final re-run. That re-run is the fresh pass at the end that produces the reported numbers. Measuring candidate changes begins after these two stages.